Fatima runs network security at a manufacturer whose GitHub server sits behind a firewall that admits only office traffic. The engineering lead wants Claude to work on repositories in the cloud and comment on pull requests, and asks her what has to be opened.

For Claude Code sessions that Anthropic hosts, the GitHub Enterprise Server (GHES) instance has to be reachable from Anthropic infrastructure. Claude depends on that path to clone repositories and to post review comments. Because the instance is behind a firewall, Fatima allowlists Anthropic's outbound IP addresses, which lets that traffic through to the GHES host. This is a network requirement on top of the one-time connection that an Owner makes in the Claude organization. Claude Code supports GHES on Team and Enterprise plans.